The Task 3 workflow of the initiating-coverage skill, in Anthropic's financial-services repository, marks its discounted cash flow (DCF) sensitivity analysis as CRITICAL. It tells Claude to build two two-way tables of price per share. Table 1 varies the weighted average cost of capital (WACC) against the terminal growth rate. Table 2 varies revenue CAGR (compound annual growth rate) against the EBITDA margin in the terminal year. Each table carries a note of its base case.